Noor tests a Model Context Protocol (MCP) server that runs both locally and remotely. She notices it behaves differently in the two setups and keeps a private spreadsheet of quirks, unsure which differences are intended.

The MCP Transports Working Group, which evolves transport bindings (the framing, delivery and connection rules of each transport), measures its success partly on this question. One of its criteria is that adopted transport-agnostic protocol behavior, meaning behavior not tied to one transport, stays consistent across transports. Differences specific to a binding are to be explicit, and validated by implementation evidence and applicable conformance scenarios. The group contributes transport scenarios to the Conformance Testing project, whose maintainers own the conformance suite. Noor can take her unexplained quirks to the group as a problem statement in the `modelcontextprotocol/transports-wg` repository.